**Q: We've updated one Claude Managed Agents agent many times. Is there an `ant` one-liner showing when each revision was created, without the full records?**

Yes. Versions have their own subcommand, `ant beta:agents:versions list`, which takes the agent through `--agent-id`. Here `$FIRST` is filled from the agent list, but any agent ID works:

```sh
FIRST=$(ant beta:agents list --transform id -r --max-items 1)
ant beta:agents:versions list --agent-id "$FIRST" --transform '{version,created_at}' --format jsonl
```

The GJSON path `{version,created_at}` trims every record to those two fields, and `--format jsonl` writes one JSON object per line, which suits line-based tools. You don't need to set a header for this beta resource, because the `beta:` prefix makes `ant` send the right `anthropic-beta` header automatically.